fraud-detection is one of the skills in the Claude for Healthcare plugin from the anthropics/healthcare GitHub repository. Its input is a Medicare/Medicaid claims corpus, which it screens for fraud, waste and abuse. Its output is a set of investigation referrals that are ranked and fully cited. The referrals are meant for an SIU or program-integrity team.